Every morning a security analyst at a retailer moves between several tools to look into suspicious alerts. Down the hall, a service desk lead works through incoming requests, and a finance colleague gathers figures for a weekly report. All three wonder whether an AI could work with the systems they already depend on.

Tines 3B, an enterprise AI platform powered by Claude, lets teams connect Claude to the systems and data they rely on. Its Claude Marketplace listing names three example tasks: investigating threats, processing requests and preparing reports. These match the analyst, the service desk lead and the finance colleague in turn. The listing ends its examples with "and more," so the three tasks are illustrations and not a complete list.